Liability, collision, comprehensive, medical payments and uninsured/underinsured motorist coverage are the five standard items that Acme's car policies typically include in Anthropic's customer support example for the Claude API. Rental car reimbursement, roadside assistance and new car replacement are listed after them as optional. The Python example gives this material its own triple-quoted string, enclosed between `<static_context>` and `</static_context>`. Electric car details get a separate string of the same form, `STATIC_ELECTRIC_CAR_INSURANCE`. The one with the numbered coverage list is `STATIC_CAR_INSURANCE`.